An "old patterns" section is the one place where an Agent Skill may keep time-sensitive information; everywhere else, an effective Skill leaves it out. Three related checks apply to the writing before the Skill is shared for Claude to use. Terminology stays consistent from start to finish. Examples are concrete rather than abstract. Workflows are laid out in clear steps, as in a code review process that goes from analyzing structure, to checking for bugs, to suggesting improvements, to verifying project conventions.